**Q: Am I right that the creation timestamp on a Claude Tag Slack channel stays put when people edit its settings later?**

Yes. In the `anthropic_beta_claude_tag_slack_channel` data source of the Anthropic Terraform provider (public beta), the read-only string `created_at` is the time the channel was set up, by whichever route that happened. It does not change for as long as `id` does not, where `id` is the channel's identifier starting with `slch_`.

The guarantee is tied to that identifier: two reads that return the same `id` return the same `created_at`. Edits to settings show up in a different attribute, `updated_at`, which moves on every change to a setting.